**`always_allow` and untrusted input**

`always_allow` is a tool permission value that has a firm recommended limit in Claude Managed Agents (beta). When an agent reads untrusted input, none of its tools that write files, run commands, or change records should be on `always_allow`. The underlying decision is which tools and credentials the agent holds at the time it reads that input, and the aim is to keep untrusted input away from powerful tools.